Custom fine-tuned models for specialized tasks were among the AI plans that Anthropic's case study attributed to Coinbase, the cryptocurrency exchange that uses Claude. The remaining items, likewise described as future plans, were exploring how AI could apply to crypto trading, security, and product development, bringing AI to more business functions, and expanding personalized support enriched with customer data.